SEP-1319, a Final Model Context Protocol (MCP) proposal created on 2025-08-08, draws an architectural boundary between two layers. The data layer is the "what": a transport-agnostic payload definition such as `CallToolRequestParams`, representing the core information exchanged. The transport layer is the "how": a protocol-specific wrapper such as the JSON-RPC `CallToolRequest` object, which describes how the data is sent.